Code that already downloads chat uploads from the Compliance API can be reused for some Claude Enterprise project attachments but not all. When the attachment is a `project_file`, its ID works with the endpoints used for a message's `files` entries: Download file content and Get file metadata. A `project_doc` attachment needs another branch. Its plain-text content comes from Get project document content, and its metadata alone comes from Get project document metadata.